`TurnLeft`, `TurnRight`, `TurnUp`, `TurnDown`, `ZoomIn` and `ZoomOut` are the movement methods of the Zoom Meeting SDK's `IMeetingCameraHelper`, the helper for remote camera control. The first two pan the camera, the next two tilt it, and the last two zoom. Every one of them accepts a range value from 10 to 100, with 50 as the default. A higher value gives faster or larger movement. The Zoom plugin's Windows Meeting SDK guide calls each at the default value:

```cpp
cameraHelper->TurnLeft(50);   // Pan left
cameraHelper->TurnRight(50);  // Pan right
cameraHelper->TurnUp(50);     // Tilt up
cameraHelper->TurnDown(50);   // Tilt down
cameraHelper->ZoomIn(50);     // Zoom in
cameraHelper->ZoomOut(50);    // Zoom out
```